Members who have set neither "Instructions for Claude" nor Cowork "Global instructions" are absent by default when the Claude Compliance API lists personal preferences, so the result can be shorter than the organization's membership. To get a row for every current member, with `null` in place of each unset value, pass `include_unset=true` to the beta endpoint `GET /v1/compliance/organizations/{org_uuid}/user_preferences`. The parameter is false when omitted.